**The kinds of tickets we get drift every few months. How would I measure whether our Claude routing setup keeps pace?**

The criterion for this is adaptation speed: how quickly Claude adjusts to new categories or changing ticket patterns. To test it, introduce new ticket types and measure how long it takes to reach satisfactory accuracy on those categories. More than 90 percent is one example of a satisfactory level; define yours with the support team. The target is adaptation within 50–100 sample tickets. So if you add, say, a category for a newly offered service and accuracy on it passes your threshold after 70 samples, the router has met the goal.